**Converting a Claude API cURL sample for Google Cloud**

Suppose you have a cURL command written for `https://api.anthropic.com` and want it to go through your Google Cloud project. First, swap that host for a project-scoped base URL such as `https://claude.googleapis.com/v1/projects/{project}/locations/global/workspaces/{workspace}/invoke`. Second, delete the `x-api-key` header and add `Authorization: Bearer` followed by a Google access token. Third, drop any `anthropic-workspace-id` header, because the workspace ID now sits inside the URL. Those edits to base URL, authentication and workspace are the three differences that turn a Claude API call into a call to Claude Models on Google Cloud (Anthropic managed).